Control over the folders that the closed Claude Science desktop app writes on members' computers rests with the organization's endpoint tooling, as with other local application data. Some app data does go to Anthropic, such as session transcripts, which Enterprise organizations with the Compliance API enabled can access. The folders themselves have no Anthropic-hosted copy, which puts them outside both Org Data Export and Custom Data Retention.